**A counter that looks like a running-session count on one-shot runners**

In a one-shot Claude Code self-hosted environment, where runners use `--capacity 1` and `--drain-grace-sec 0`, a runner's series vanish when the process exits shortly after its only session. One lifecycle counter still shows up dependably, because it goes up when the session's child process spawns and remains scrapeable until the session is over. Its value approximates how many sessions are running now, and should not be read as a cumulative total. That counter is `sessions_started_total`. The self-hosted environments feature is offered in public beta to Team and Enterprise plans.